Quillit, Civicom's product for qualitative market researchers, planned at the time of Anthropic's case study to use Claude to streamline the entire research lifecycle. Two ideas were being explored then: an AI moderator for interviews, and the generation of PowerPoint presentations from Quillit reports. The case study presents both as explorations, not as released features.